Halfway through a session, a robotics club's firmware helper stops dead. Claude asked to open a file whose name it had slightly wrong, the handler threw an exception, and the conversation ended there.

Failures in the Claude API's bash tool (`bash_20250124`) and text editor tool (`text_editor_20250728`) are meant to be reported back. Both tools are client-executed, so the application catches the failure and returns a `tool_result` that carries the error text in `content` and sets `is_error` to `true`:

```json
{"type": "tool_result", "tool_use_id": "...", "content": "File not found: src/motor_contrl.c", "is_error": true}
```

The `tool_use_id` identifies the call being answered. Returning this block lets Claude recover, because it receives the reason for the failure. The same shape serves both tools, whether the problem is a missing file, a `str_replace` with zero or several matches, or a shell operation that failed.